**Q: Suppose QuickDesign adds a model that fits better than the current default. What has to change in the skill files?**

The QuickDesign CLI skill describes its own upkeep in up to two steps. First, add a model card at `models/<slug>.md`, where the slug is the new model's identifier, and copy the format from any existing card. The second step is conditional: if the new model becomes the universal default, update cardinal rule #0 and the decision tree. Cardinal rule #0 is the rule in SKILL.md that sets the default video model, which it names as `seedance-2.0-r2v`, and the decision tree is the pair of tables that tells Claude which document to open first.